Eight million cached tokens can pass through the Claude API in a minute alongside two million uncached ones, and only the two million are measured against the input tokens per minute (ITPM) limit. That is how an organization with a 2,000,000 ITPM limit and an 80 percent cache hit rate effectively processes 10,000,000 total input tokens per minute. Exemption from the rate limit is not exemption from billing: those cached tokens are charged at a fraction of the base input price, called the cache read rate.